# Design note: choosing `ask` or `blocked` for a connector tool in Claude Code

An organization has two per-tool controls for claude.ai connectors, the MCP-based integrations that Claude Code can use. They differ in what Claude sees and in how far they reach.

## `blocked` removes the tool

Claude Code filters a blocked tool out before Claude sees it, so the tool is absent from Claude's tool list. People can still see what happened: where Claude Code fetches connectors itself (terminal, VS Code, JetBrains and Agent SDK sessions), the `/mcp` tool list keeps the entry and marks it `turned off by your organization`.

The reach is wide. The Claude desktop app and claude.ai chat honor the same setting, so Claude can't use the tool there either. A plan to hide a tool from desktop sessions while keeping it in chat can't be built with this control. When all of a connector's tools are blocked, the desktop app skips the connector altogether.

## `ask` keeps the tool behind a prompt

With `ask`, Claude Code prompts on every call and gives the reason `Your organization requires approval for this tool`. The `acceptEdits`, `auto` and `bypassPermissions` permission modes still show it, matching allow rules don't skip it, and terminal users can't save their choice.

The gap is the desktop app's local and SSH sessions. The app strips `blocked` tools before it delivers a connector, but `ask` doesn't reach Claude Code, which applies the session's ordinary permission rules to those tools.

## Consequence

For a tool that Claude must never call, `blocked` holds in desktop sessions too. For per-call approval, `ask` works outside the desktop app's local and SSH sessions only.